**Q: I made `config` and `data` folders as my own user for the MCP tunnel on Claude Platform. Good to go?**

One step is missing: `data/` has to be owned by UID `65532`. The containers in the reference Docker Compose stack run as that non-root user and need write access to `data/`, which is where the setup component puts its output on the programmatic access path.

The full preparation sequence is:

```bash
mkdir -p mcp-tunnel/{config,data}
cd mcp-tunnel
sudo chown 65532:65532 data
```

The `chown` targets `data` only. Stay in `mcp-tunnel/` afterward, since the remaining install steps, such as writing `docker-compose.yaml`, run from there. MCP tunnels on Claude Platform are in research preview.